Priyanka, a consultant who looks after a charity's Slack setup, is tracing a Claude setting back to the channel itself. The identifier in her output looks nothing like the channel codes she knows from Slack, and she wonders whether something is wrong.

Nothing is. In the Anthropic Terraform provider's `anthropic_beta_claude_tag_slack_channels` data source (the provider is in public beta), `items.sources` names the settings level that each value comes from. The `slack_channel` member of `items.sources.guest_policy` and of `items.sources.instructions` has one read-only string, `slack_channel_id`. It is the channel's identifier and starts with `slch_`, the same prefix as `items.id`.

The name can mislead, because the data source's optional `slack_channel_id` argument takes Slack's identifier for a channel instead. Slack's identifier starts with `C` or `G`, such as `C0456EFGH`, and each item shows it at `items.slack.channel_id`.